Whenever Arjun, a frontend developer, asks Claude Code to locate JavaScript files, the list includes generated build output that his repository already tells Git to skip. He has been typing "leave out the build folder" into every prompt.

This comes from the default behavior of Claude Code's Glob tool, which returns all matching files, gitignored ones included. The environment variable `CLAUDE_CODE_GLOB_NO_IGNORE` controls it, and the value that makes Glob respect `.gitignore` patterns is `false`:

```bash
export CLAUDE_CODE_GLOB_NO_IGNORE=false
claude
```

Adding that `export` line to `~/.bashrc` or `~/.zshrc` keeps it for every session. The `@` file autocomplete is not affected by this variable, because it has a separate setting of its own, `respectGitignore`.